**Three context management strategies reported per model**

Three context management strategies are reported individually for a model in the beta Models API of the Claude platform. Their keys are `compact_20260112`, `clear_tool_uses_20250919` and `clear_thinking_20251015`. Code that reads any of the three has to allow for null, because the value's type is `BetaCapabilitySupport` (an object with a `supported` boolean) or null. A plain `supported` boolean for the capability overall sits beside them, and the object containing all four fields is `BetaContextManagementCapability`.